`/slides [brief]` is a Claude Code skill that makes a new presentation as a Claude Slides artifact, filled in from the brief you write after the command.

```text
/slides a quarterly review of the platform team
```

It requires Claude Code v2.1.265 or later, a session where artifacts are available, and an account where the Slides template is available. If any of these is missing, the command doesn't appear. Claude Desktop on a third-party provider has separate requirements.